**Q: My script reads `connector_id` from every connector-related permission on a role, but some rows don't have it. What am I missing?**

You are probably hitting `all_connectors` rows, which have no identifier. In results from the Claude API's List RBAC Role Permissions endpoint (beta, Claude Enterprise only), the fields inside `resource` depend on its `type`. A resource of type `"connector"` includes `connector_id`, the ID of the connector the permission applies to. One of type `"organization"` includes `organization_id`, the organization's UUID. A resource of type `"all_connectors"` contains nothing but its `type`:

```json
{ "type": "all_connectors" }
```

Check `resource.type` first so that your script doesn't look for an ID on those rows.